**If someone stops the session, will my long `@beta_tool` function be interrupted?**

*I'm designing a synchronous custom tool that does a lengthy export, running in a Python SDK worker for self-hosted Claude Managed Agents. I assume a stop cancels it like anything else.*

It won't be canceled. A Python SDK worker has no way to cancel a synchronous custom tool, meaning one defined with `@beta_tool`. When it detects the stop, the worker waits for such calls to finish, for at most 150 seconds across all of them together. Any call still unfinished after that gets an error result posted for it, and the tool is left running.

Your export could therefore keep going after its call has been reported as an error. Self-hosted Managed Agents is in beta.